**Cleared copies of `clear_at` messages: cost and status**

A `clear_at` system message (Claude API beta `mid-conversation-system-clear-at-2026-08-21`) is a one-turn reminder that is cleared by the next user message. After clearing, it renders nothing and contributes zero input tokens, so keeping it in `messages` is free. It still belongs to the record used by preserved thinking, the check on models such as Claude Fable 5.1 that ties each `thinking` block's `signature` to all messages before it. Every old copy therefore stays in its position with identical bytes.